**Which numbers belong in the report when some test cases should trigger and others shouldn't?** I'm new to this. My Claude app decides whether a ticket gets escalated, and I planned to report percent correct.

Percent correct is accuracy, and on its own it isn't the recommended metric for an eval set containing both positives (tickets that should escalate) and negatives (tickets that shouldn't). Use the confusion-matrix metrics:

- **Precision:** of the tickets the app escalated, the share that deserved it.
- **Recall:** of the tickets that deserved it, the share the app escalated.
- **Specificity:** of the tickets that didn't deserve it, the share the app left alone.

Propose these three when you settle the grading method for the eval.